A travel startup is planning an itinerary agent, and the tech lead has to fill in a release checklist. It asks where each dependency can run and how mature it is. The company works on AWS, and she also wonders whether choosing an older model would get her a non-beta version of the visual editor.

Claude Managed Agents is available in beta on two platforms: the Claude API and Claude Platform on AWS. Her AWS preference is therefore served by Claude Platform on AWS, with the same beta status as the Claude API. The model choice doesn't change the answer to her second question, because the Claude Console agent builder is in beta on every model. On the checklist she records beta for both Managed Agents and the builder, and notes the required beta header, `managed-agents-2026-04-01`.